**Q: Which `anthropic` Python release is the first on Claude API version `2026-10-21`?**

Version 2.0.0 of the Anthropic Python SDK is the first to use API version `2026-10-21`. All Claude API requests use an API version, and the Python SDK uses the one that was current when its major version came out. That's why reaching `2026-10-21` from an earlier release takes a major upgrade, and a minor update within an older major version won't get you there. After upgrading, confirm the SDK version that your code loads at runtime:

```python
import anthropic

print(anthropic.__version__)
```

If the output is lower than 2.0.0, your environment is running a release from before the SDK adopted `2026-10-21`.